**Review comments on a Python chat handler that sends the user profile ID only sometimes**

The service resells Claude API access, so each customer company has a user profile whose `access_type` is `passthrough`. The profile's `uprof_` ID attributes requests to that company. Under review, using the Anthropic Python SDK:

```python
client = anthropic.Anthropic()

def reply(messages, profile_id, is_first_turn):
    if is_first_turn:
        return client.messages.create(
            model="claude-opus-5-6",
            max_tokens=1024,
            messages=messages,
            user_profile_id=profile_id,
        )
    return client.messages.create(
        model="claude-opus-5-6",
        max_tokens=1024,
        messages=messages,
    )
```

**Blocking: later turns go out with no ID.** One conversation should use one `passthrough` ID on all of its requests. Moving between that ID and a different ID, or no ID at all, lets the API discard thinking blocks (the model's reasoning) from earlier turns, the same treatment it gives blocks from another account. Here `claude-opus-5-6` would then answer without that reasoning.

**Blocking: check the token counting path as well.** The same switch can cause a token count to omit those earlier thinking blocks. Any token counting request made for this conversation needs the customer's ID too.

**Note for the planned move to message threads.** With a message thread, the switch shows up as an error: the request to continue the thread returns `404`, and the SDK thread helper responds by replaying the conversation in a new thread.

Suggested replacement:

```python
def reply(messages, profile_id):
    return client.messages.create(
        model="claude-opus-5-6",
        max_tokens=1024,
        messages=messages,
        user_profile_id=profile_id,
    )
```

`profile_id` should come from our own record of the signed-in customer, never from a value their client sends.